**We run lots of multi-turn jobs through Message Batches. Can I add the `thread` field there to shrink the payloads?**

You can't. Message Threads, the beta feature where the Claude Messages API briefly stores a conversation so that later requests carry only new messages, is not supported with Message Batches. Leave `thread` out of batched requests and include the full conversation in each one.

Threads belong on ordinary `POST /v1/messages` calls, with the `message-threads-2026-08-12` beta header on every request. They are meant for long multi-turn loops such as an agent's tool loop or a long chat, and a thread expires 5 minutes after its last request. They don't change pricing or rate limits, so going without one costs you nothing on those two fronts.